**Q: Sanity check on my Python wait logic: retrieve the session in a loop and exit when the status is `terminated`. Or should it be `idle`?**

Neither is right on its own. A Claude Managed Agents (beta) session that completes its work goes `idle`, so a loop waiting for `terminated` misses normal completion. `terminated` appears only after an unrecoverable error or after the session is archived.

```python
retrieved = client.beta.sessions.retrieve(session.id)
print(f"Status: {retrieved.status}")
```

Seeing `idle` there isn't proof of completion either. A session can be `idle` while a workflow run is still open, and `idle` also covers waiting for a user message or a tool confirmation. Before declaring the work done, account for open runs too.